The scopes `read:compliance_user_data` and `delete:compliance_user_data` divide the work of the Compliance API's content endpoints for Claude Enterprise. The read scope covers retrieval of claude.ai chats, files, projects and attachments, and a Compliance Access Key used purely for retrieval needs nothing beyond it. The delete scope matters only for the delete endpoints, where it is required on top of the read scope and does not replace it.